`bundle_on_call` marks a Bundle as part of the organization's on-call setup. The Claude Tag API (beta, Claude Enterprise organizations only) refuses a change request for that Bundle with status `400` and this message:

```text
bundle_id: the on-call bundle is edited in claude.ai
```

The refusal applies even when the request would change nothing. Make the change to the Bundle in claude.ai instead.